`gsc-performance-baseline` is a read-only skill shipped in Google Search Console – Automations.app, a plugin in the Claude marketplace. It summarizes four Search Console metrics over comparable periods: clicks, impressions, CTR (click-through rate) and average position. For its input, the plugin's listing says the skill uses a Performance export or an authorized report.